An instructor preparing a workshop wants a small template showing students how one Claude Code slash command can accept a typed name and then ask follow-up questions. The command-development skill in Anthropic's plugin-dev plugin (repository anthropics/claude-plugins-official) includes this example:

```markdown
---
argument-hint: [project-name]
allowed-tools: AskUserQuestion, Write
---

Setup for project: $1

Now gather additional configuration...

Use AskUserQuestion for options that require explanation.
```

The block between the `---` lines is the YAML frontmatter. It sets `argument-hint: [project-name]` for the expected argument, and `allowed-tools` lists two tools: AskUserQuestion, which presents multiple-choice questions, and Write. In the body, `$1` is the positional argument that supplies the project name. After that line, the command gathers the remaining configuration through AskUserQuestion, because options that need explanation fit questions better than arguments.